A voice assistant for a car-rental desk speaks a short line while it checks availability, so callers don't hear silence. It reads aloud whatever Claude says ahead of the tool call. After the company tries a different model on the Claude API, the line is no longer spoken, although the lookup still runs.

The code looks only at `text` blocks, and that is one of two places such a remark can be. A remark from Claude before a tool call arrives as a `text` block or, on some models, as a progress update inside a `thinking` block.

An app that runs on more than one model should account for both forms and check which one each model returns. Wherever the remark lands, the assistant message still goes back whole with the tool result, with its `thinking` and `redacted_thinking` blocks in their original order.